You may find a plugin in your Claude plugins list that you never added, if you're on a Team or Enterprise plan, where your organization can install plugins for you. When it was placed there but you're free to switch it off, the organization set it to **Installed by default**. When it stays on permanently, with no way for you to disable or remove it, the organization made it **Required**.